Line Keys is a Zoom Phone API tag with three operations, each scoped to an extension through `{extensionId}`. `listLineKeySetting` gets line key position and settings information, and `BatchUpdateLineKeySetting` batch-updates that information on the same path. `DeleteLineKey` deletes a line key setting and adds `{lineKeyId}` to the path. The Zoom plugin's Phone reference in Anthropic's knowledge-work-plugins repository lists them as follows:

```
GET    /phone/extension/{extensionId}/line_keys
PATCH  /phone/extension/{extensionId}/line_keys
DELETE /phone/extension/{extensionId}/line_keys/{lineKeyId}
```